**Specific XML tag names versus generic ones**

XML tag names in a Claude prompt generally work better when they are specific. The author chooses the name freely, since no official XML specification governs it, so several names are possible for the same block of text. For sales data, `sales_records` says more about the contents than `data` or `records` does, which makes it the stronger choice as a rule. The generic names are still permitted; the preference for specificity is a general tendency and not a requirement.